**Claude Mythos Preview: where the advisor tool lists it**

Claude Mythos Preview is a supported model for the advisor tool on the Claude API, but it is not listed for the tool on Claude Models on Google Cloud (Anthropic managed). The advisor tool is a beta feature in which an executor model consults a higher-intelligence advisor model during generation. The gap on Google Cloud is specific to the Preview model: Claude Mythos 5.2, Claude Mythos 5.1 and Claude Mythos 5 are all listed there for the Messages API.